**`max_tokens`: `1` with a prefill, `1024` without**

`max_tokens` (`maxTokens` in Java and PHP, `MaxTokens` in C# and Go) counts thinking tokens. On Claude Opus 4.5, a one-letter quiz request with a prefill, a developer-written final `assistant` message, sets it to `1`. The prefill-free Python version on `claude-opus-5-6` sets `1024`, and its `system` prompt moves the reasoning into thinking so that the reply carries no explanation.

```python
import anthropic

message = anthropic.Anthropic().messages.create(
    model="claude-opus-5-6",
    max_tokens=1024,
    system="Answer with only the letter of the correct option. Work it out in your thinking first. The reply is plain text with no Markdown and holds nothing but the answer.",
    messages=[
        {"role": "user", "content": "What is Latin for ant? (A) Apoidea, (B) Rhopalocera, (C) Formicidae"}
    ],
)
```